**Q: My team is deciding whether to bother with remote MCP servers for our Claude API app. What do we actually gain?**

You gain reach. A remote MCP server is a server, deployed by a company, that provides remote access to services and tools through the MCP protocol. Connecting one to Claude with the Anthropic MCP connector API expands the capabilities available in your application. The benefit applies to two groups: developers, who get more services and tools to build with, and end users, who can do more through the product. To judge the value for your own app, check whether a company has deployed a server for a service that your users need Claude to work with.